`/explore-data`, the profiling skill in the data plugin of anthropics/knowledge-work-plugins, applies one set of checks to all columns regardless of type. It calls for the null count and null rate, and for the distinct count together with the cardinality ratio, defined as distinct / total. It also calls for the most common values, the top 5-10 with their frequencies, and the least common values, the bottom 5, which are listed to spot anomalies.